**Can I make Claude stop writing when it reaches a certain string?**

*I currently cut off the end of the response in my own Python code after it arrives. Does the Claude API have a way to halt generation at a marker I choose?*

Yes, this is called a stop sequence: a string that ends the response as soon as Claude generates it. You pass stop sequences as a list in the `stop_sequences` parameter of `client.messages.create`. In Python, with `client`, `model` and `messages` already set up, it looks like this:

````python
params = {
    "model": model,
    "max_tokens": 1000,
    "messages": messages,
}
params["stop_sequences"] = ["```"]

message = client.messages.create(**params)
````

Here the response ends the moment Claude writes three backticks. The value is a list even when it holds just one string.